A buy-side analyst has one stock reporting soon and wants to know what an AI-generated preview looks up before anything else. In the S&P Global plugin in the anthropics/financial-services repository, the `earnings-preview-single` skill starts with Phase 1, Company Profile & Setup. It tells Claude to take these steps:

1. Parse the single company ticker from `$ARGUMENTS`, stripping whitespace.
2. Run `mkdir -p /tmp/earnings-preview` to create the working directory.
3. Call `get_latest()` to establish the current reporting period.
4. Call `get_info_from_identifiers` and record market cap and industry.
5. Call `get_company_summary_from_identifiers` and record the business description.
6. Call `get_next_earnings_from_identifiers` and record the upcoming earnings date and fiscal quarter name.

The last call matters because the skill forbids inferring the fiscal quarter from the calendar date, as many companies have non-standard fiscal years.